Putting a profile identifier in a header is the mistake to avoid when calling Claude on Amazon Bedrock's `bedrock-runtime` endpoint, which serves the `InvokeModel` and `Converse` APIs. Send it inside the request body. Model choice matters as well, because user profiles are supported there only on the models that accept a user profile ID.